**"Assume the stop was right."**

This sentence is part of Anthropic's sample note for Claude Opus 5.6, sent in a `user` message after a safety classifier stops a response. The note reduces remarks in which the model calls the refusal a mistake, which can leave users unsure whether the refusal was correct.

```text
Your response above was stopped by a safety classifier — this is not a tool or API error. The rest of it was withheld, and tool calls in it that had not finished did not run. Do not produce that content again, even reworded. Assume the stop was right. Tell the person that an automated safety check stopped the response and don't guess why it happened.
```